**Our Google Cloud org only lets us share resources with approved domains. How do we get Anthropic's service account through for CMEK?**

That policy is domain restricted sharing, the constraint `constraints/iam.allowedPolicyMemberDomains`. When your Google Cloud organization enforces it, it blocks the IAM grant that gives Anthropic's service account access to the Cloud KMS key serving as your Claude customer-managed encryption key (CMEK).

You have two ways past it. One is to add a project-level exception. The other is to allow Anthropic's Cloud Identity customer ID, which you get by contacting Anthropic. Either option is enough, and organizations that don't enforce the constraint can skip this.